**Q: A colleague told me clinical monitoring always means on-site visits and checking every data point. Is that how the NIH/FDA template in Anthropic's clinical-trial-protocol skill describes it?**

It doesn't. The template, in the anthropics/healthcare GitHub repository, describes monitoring along three dimensions and gives examples of each. Type can be on-site or centralized. Frequency can be early, for initial assessment and training, versus throughout the study. Extent can be comprehensive, meaning 100% data verification, versus targeted or random review of certain data, meaning less than 100% data verification. On-site monitoring with full verification is one combination among these. The template says the choices depend on factors considered during the risk assessment.